**Model training setting: five-year retention on Claude consumer plans**

The model training setting on Claude Free, Pro and Max (Model Improvement in Privacy Settings) allows Anthropic to use a user's chats or coding sessions to improve Claude. When a user allows this, Anthropic may retain the data in a de-identified format for up to 5 years in its model training pipelines. The period is limited in scope: it covers only chats that are new or resumed after the setting has been enabled.